One string covers the Claude API, Claude Platform on AWS, and both the Anthropic managed and Google managed forms of Claude Models on Google Cloud when an application targets Claude Opus 5.6. No date needs to be appended and no alias exists alongside it, since the ID is fixed:

```text
claude-opus-5-6
```

Microsoft Foundry lists the same ID, but there the value sent as the model ID is the name of the deployment that the developer created.